Priya runs product for a small mobile team, and every other Monday she spends the morning turning a messy backlog into a plan for the next two weeks. She wants help with the whole job: deciding what fits, working out how much the team can take on, and writing it all down.

The sprint-planning skill covers that job. It belongs to the product-management plugin in Anthropic's GitHub repository anthropics/knowledge-work-plugins, and it plans a sprint by scoping work, estimating capacity, setting goals and drafting a sprint plan. The plugin is primarily designed for Cowork, Anthropic's agentic desktop application, though it also works in Claude Code. Priya installs it with two commands:

```
claude plugin marketplace add anthropics/knowledge-work-plugins
claude plugin install product-management@knowledge-work-plugins
```